**Q: CourtListener plugin for Claude: how many tools, and which ones handle search and data retrieval?**

The CourtListener plugin, which connects Claude to the Free Law Project's legal research platform, lists 14 tools in the Claude marketplace. Seven of them are for search and data retrieval:

- `search`
- `get_endpoint_schema`
- `call_endpoint`
- `get_endpoint_item`
- `get_choices`
- `get_counts`
- `get_more_results`

The other seven cover different jobs. Three tools deal with legal citations, and four manage alerts for searches and for dockets, the records of filings in court cases.